`executor.submit` takes the compaction call off the conversation's path in a Python implementation of background compaction (beta, Claude API). The request receives a copy of the history, and `sent` stores how many messages it held for the later swap.

```python
executor = ThreadPoolExecutor(max_workers=1)

sent = len(history)
pending = executor.submit(
    client.beta.messages.create,
    model="claude-opus-5-6",
    max_tokens=16000,
    system=SYSTEM,
    betas=["compact-2026-09-04"],
    messages=history.copy(),
    compaction={"type": "summarize"},
)
```

Here `client` is an `anthropic.Anthropic()` instance and `SYSTEM` is the system prompt. The ordinary conversation requests pass `betas=["compact-2026-09-04"]` too.